**Q: I own the project and read the outputs myself. Is my spot check enough to approve switching to a cheaper Claude model?**

Your review is not sufficient for that change. In the `/claude-api cost-optimize` workflow, when the owner's manual review is the only check, it can gate free wins, which are changes like prompt caching or batch processing that cut spend without lowering output quality. It never clears a tradeoff lever, and a model switch is one, as is a change of effort. Tradeoffs change what the model can do, and overshooting costs quality. You can sign off on the free wins by eye, but the model change waits until an eval covers that workload.